**When a Claude account cannot be deleted without help**

Not every consumer Claude account can be deleted by the user alone through the "Delete Account" button under Settings and Account. A user on a plan such as Free, Pro or Max who looks in the account may find it noted there that deletion needs another step. That notice marks one of the scenarios in which the user must get in touch with Anthropic's team to have the account deleted.